A program officer at a foundation is reviewing AI tools meant for low-wage workers. His question is practical: when such a tool gives advice, does anyone follow it, and does anyone end up better paid?

Anthropic's customer Q&A with the National Domestic Workers Alliance (NDWA) reported two numbers for Ask Aya, the AI support tool that NDWA built on Claude for nannies, house cleaners, and home care workers. Among Ask Aya's beta testers, 93% acted on the tool's advice, and 25% negotiated increases in compensation. The first figure speaks to whether people used what the tool told them, and the second to a change in pay. When the program officer cites them, he should note that both describe beta testers rather than the domestic workforce as a whole.